It is late in the evening and Amara, a site reliability engineer at a streaming company, sees errors climbing. She needs to open an outage record, check who is on duty, adjust an alarm, mark the moment on the charts and send a colleague a link.

The Grafana (self-hosted) plugin for Claude Code has a tool category for each step. The Incidents tools handle incident creation and activity tracking. The OnCall tools give schedule and shift visibility. The Alerting tools manage rules and contact points. The Annotations tools handle CRUD (create, read, update, delete) and tag management. The Navigation tools provide deep linking, including to specific panels. For the steps that write, Amara's Grafana service account token needs the Editor role.